Two engineers at a 3D-printing service disagree about where the Claude agent's model-slicing commands should run. One prefers the isolation system the team built itself; the other wants the company's Kubernetes cluster. Both worry that their option might be unsupported.

Either can work with self-hosted sandboxes, a beta feature of Claude Managed Agents. An environment of type `self_hosted` acts as a work queue, and an environment worker, a process on your infrastructure, claims sessions from it, runs each tool call locally and posts the result back. A worker can be built on any sandboxing platform, so the in-house system qualifies without appearing on a provider list.

For Kubernetes, use Anthropic's Helm chart, which is also one of the ways to launch one sandbox per session. The slicing commands stay on company hardware in both cases, while Claude itself runs on Anthropic's side.